After a weekend at a rented cabin, Priya, a secondary school teacher, has money to sort out in both directions. She owes one friend for fuel, and four others owe her for groceries. She wants to know whether a Claude plugin covers groups as well as single friends.

The Versine plugin, listed on the Claude marketplace, includes these tools for paying and requesting money:

```
settle_up
settle_up_group
ask_to_settle
ask_to_settle_group
cancel_request
get_request_approval
```

Both `settle_up` and `ask_to_settle` have a group counterpart, `settle_up_group` and `ask_to_settle_group`, which matches the plugin's stated purpose of sending, requesting and splitting money with friends. The remaining two, `cancel_request` and `get_request_approval`, concern requests. According to Versine's listing, Claude drafts a payment or request, and nothing leaves Priya's account until she approves it with her passkey in the Versine app.